Before approving a redesign, a startup's engineering lead wants a number: if a small model does the web reading and a large model only plans, how much of the reading really lands on the cheap bill? The design is the orchestrator pattern in Claude Managed Agents (beta API), where a frontier orchestrator plans and synthesizes while cheap workers read pages in parallel threads. The Claude Cookbook notebook on this pattern, published July 2, 2026, reported that 84-98% of the two-model team's input tokens were billed at the worker rate on the authors' runs. Those runs were made before the notebook moved to the `multiagent_20261001` type, and token volumes vary between runs. The lead can compute the same share by dividing the worker threads' input tokens by the input tokens of all threads in the session.